**The `user.message` event in Managed Agents**

`user.message` is the `type` of a user message event in a Managed Agents session conversation (beta, Claude API), represented by the `BetaManagedAgentsUserMessageEvent` object. Its `id` string uniquely identifies the event. Its `content` field is an array of blocks, each of which can be a text, image, document or redacted block. The `processed_at` date-time records when the agent finished processing the message; this field is optional and can be null.